`traces.enabled` is a Boolean on the `anthropic_telemetry_destination` resource of the Anthropic Terraform provider that controls whether an OpenTelemetry destination receives traces. It defaults to true on create, and it cannot be null. If you remove `enabled` from the Terraform configuration, the destination keeps its current value. Turning traces back on therefore needs the value set explicitly:

```terraform
traces = { enabled = true }
```